An agent that should fetch pages with no domain list of its own needs only a short entry in the `configs` array of its Claude Managed Agents toolset:

```json
{ "type": "web_fetch", "name": "web_fetch", "enabled": true }
```

Absence of the filter fields means the tool's own configuration restricts nothing, and `null` has the same meaning. Organization domain restrictions and an environment's `limited` networking still apply. Writing `[]` as a placeholder fails, because `allowed_domains` and `blocked_domains` reject empty lists on both `web_search` and `web_fetch`.